**Which provider option in the Claude Console wizard do I pick for Idira SWA, and can the setup be scripted instead?**

Pick Custom OIDC. Open the Workload identity page at `platform.claude.com/keys/workload-identity`, click **Connect workload** to start the wizard, select **New provider**, and then choose **Custom OIDC**.

An Idira Secure Workload Access (SWA) workload needs three resources for Workload Identity Federation: a federation issuer, a federation rule and a service account that the workload acts as. The wizard creates these for you, and once the rule exists it shows a test snippet whose IDs you copy for the workload's configuration.

Scripting is possible too. The values are the same whether you type them into the wizard or send them to the Admin API.